**Three Wflow plugin skills for documents and invoices, compared**

The Wflow plugin in the Claude marketplace, which provides agent skills for wflow.com document approval workflows, has three skills that work on invoices and documents. They differ in what they look at and in what they produce.

| Skill | Works on | Result |
|---|---|---|
| issued-invoices-import | Issued (outgoing) invoices created in another system | Invoices imported into wflow.com |
| missing-recurring-invoices | Regular received invoices absent from wflow.com for a month | An Excel basis for accruals |
| audit-trail | wflow.com documents in the "Sent to ERP" (SentToERP) state | An event-history PDF attached to each document |

Invoice direction separates the first two. The issued-invoices-import skill brings in outgoing invoices that originated elsewhere, for example in an invoicing tool, an e-shop, an ERP (enterprise resource planning) system or an Excel file kept by hand. It accepts any xls, xlsx or csv file and imports it through the wflow MCP server.

The missing-recurring-invoices skill looks at the incoming side and is meant for accountants. It finds regular received invoices, such as rent, energy, licences and services, that are missing in wflow.com for a given month. Its Excel output serves as a basis for accruals and carries details including amount, cost centre, contract and activity.

The audit-trail skill does not import invoices or look for missing ones. For documents in the SentToERP state, it generates an audit-trail PDF, meaning the document's event history, through the wflow MCP and adds that PDF to each document as a regular attachment.